**Who should own the `memory` folder on macOS: me or the service account?**

*I log in as `dana`, but our self-hosted Claude Managed Agents worker runs as `agentsvc`.*

The owner must be the worker's user, so `agentsvc`. The standard macOS command for preparing memory stores (beta) is:

```bash
sudo mkdir -p /System/Volumes/Data/mnt/memory && sudo chown "$USER" /System/Volumes/Data/mnt/memory
```

Here `$USER` is your own username, which would make `dana` the owner. That is correct only when the worker runs under your account. In your situation, replace `"$USER"` with the worker's username:

```bash
sudo mkdir -p /System/Volumes/Data/mnt/memory && sudo chown agentsvc /System/Volumes/Data/mnt/memory
```

Administrator rights are required, and the `/mnt` link still has to be defined in `/etc/synthetic.conf` afterward.